# When a plugin server can't support sign-in outside Code

Three things mainly decide whether a plugin's MCP server can accept sign-ins outside Code in Claude Desktop on 3P. Its authorization server needs dynamic client registration and has to accept `claude://claude.ai/mcp-auth-callback/sdk` as a redirect URI. Its `.mcp.json` entry can't include `headersHelper`, `oauth.clientId`, or a `${…}` placeholder in `headers` or `url`. The device has to let browsers open `claude://` links, with `disableDeepLinkRegistration` left unset or `false`. If any of these can't be met, the administrator substitutes a managed server, defined in `managedMcpServers`.